Flawless authentication does not make an AI agent harmless: an agent whose identity is fully proven can still do damage if it holds more permissions than it should. Anthropic's answer is an authorization layer that limits each agent to the access its specific function requires. In the guide "Zero Trust for AI agents", under access control and privilege management, Anthropic calls the principle being enforced Least Agency.